**A block that reaches further than the name typed**

Ines administers a monorepo in which the web app folder has its own deployment routine, listed in Claude Code as `apps/web:deploy`. She wonders whether blocking plain "deploy" catches it, or whether each folder's version needs a separate entry.

That routine is a nested skill, and a deny rule with the unqualified name covers it: `Skill(deploy)` also blocks `apps/web:deploy`. Aliases work similarly. A deny rule that names an alias blocks the skill behind it, so `Skill(review)` blocks the bundled `/code-review` through its `/review` alias.

```text
# Deny rules
Skill(deploy)
Skill(review)
```

Ines should check her team's versions. Before v2.1.260, Claude Code didn't block a nested skill listed under its qualified name when the deny rule named only the unqualified name.